# Tracing One Conversation: An Inventory Assistant with an MCP Server on Claude Opus 5.6

Suppose an inventory assistant runs on the Messages API and reaches a warehouse server through the MCP connector. The trace below follows it after a move from Claude Opus 5.5 to Claude Opus 5.6.

**First request.** The server is named `localhost:8080`, and Claude Opus 5.6 returns a 400 error because the name contains a colon. The team renames it `warehouse_stock`. Short names built from ASCII letters, digits, hyphens, and underscores work unchanged. Other names should be tested even if Claude Opus 5.5 accepted them.

**Fourth turn.** A cleanup helper strips an empty thinking block from the history. Whenever a thinking block (the model's reasoning) is sent back, the API checks that the system prompt, tools, and messages before it are unchanged. Omitting an empty block can fail that check, and Claude Opus 5.6 then returns a "bound to a different conversation" 400 error by default. The same request might have succeeded on Claude Opus 5.5. The team stops removing blocks.

**Ninth turn.** The warehouse server adds a tool. A change in an MCP server's tool list can trigger the same error. For this reason the team applies any migration fix that alters tools or the system prompt in new conversations.

**Twelfth turn.** One question is routed to a different model. The API drops the Claude Opus 5.6 thinking blocks from that request, since they don't carry over to other models as Claude Opus 5.5's blocks do for several. The application still sends the full history, so Claude Opus 5.6 can read its blocks on the switch back.

The conversation also stays in its original organization. Claude Opus 5.6 blocks work only in the account that produced them or a linked one, and are dropped elsewhere.